**How much more efficient did Orange's manga localization get with Claude?**

Anthropic's case study of Orange, a manga startup that translates digital manga into English, reports efficiency improvements of 5-7x. The comparison point is Orange's own existing localization processes, meaning the way the company prepared translated manga before. Localization here covers more than converting words: Orange's workflow also deals with the visual side of the page and with reviewing quality. The 5-7x figure is one of several results that Anthropic lists for Orange, alongside a rise in delivery capacity from 5 to 50 books per month.